Network access for Agent Skills takes a different form on each of three Claude surfaces. Agent Skills are packages of instructions and optional scripts that Claude loads on demand.

| Surface | Network access for a Skill |
| --- | --- |
| Claude API | None |
| Claude Code | Full, matching any other program on the user's computer |
| claude.ai | Full, partial or none, depending on user or admin settings |

A Skill's reach is therefore a property of the surface where it is used.